`/plugin install <name>@<marketplace>` installs a plugin at user scope right away when typed in Claude Code 2.1.339, instead of opening the details screen as it did before. Open sessions load newly installed plugins on their own, without asking or waiting for `/reload-plugins`. The release added one check too: edits to a plugin loaded from a local marketplace folder ask first in default and accept edits modes.